**Q: Sample prompt for valuing an acquisition target with Claude and Databricks?**

Claude Academy's Databricks tutorial gives this one for a private equity firm using the Databricks connectors:

```
We're evaluating TechCorp acquisition (SaaS, $45M revenue, $12M EBITDA). What's a fair valuation and how much debt can we support? Include previous due diligence records in your analysis.
```

The prompt names the target, its sector and two key financials, then asks for both a fair valuation and the debt the deal can support. Its last sentence brings in past due diligence records, which the example firm keeps searchable in an AI Search (semantic search) index. Substitute your own target and numbers.